The file operations sub-tool is one half of how Claude runs Python with the Claude API's code execution tool. It creates, views and edits files, which includes writing a script. The other half is Bash: Claude launches the finished script with a shell command, using the Python that is pre-installed in the container. Both capabilities are supplied automatically once the tool is in the request, and Claude can use any combination of them in a single request.